The session thread event stream in Claude Managed Agents gained support for event deltas on July 22, 2026. Event deltas preview text as the model generates it, and on this stream they show a subagent's text:

```http
GET /v1/sessions/{session_id}/threads/{thread_id}/stream
```

The endpoint accepted `event_deltas[]`, the same query parameter that the session-level stream uses. A limit applies per connection, which previews only the thread it is reading.